**Q: There's a `resource_arn` on each agent in my Bedrock listing. That's the IAM role the agent runs under, right? Some of mine are null, which worries me.**

It isn't a role. For Claude Managed Agents on Amazon Bedrock (beta), the `resource_arn` field returned by List Agents (`GET /anthropic/v1/agents`) is the ARN of the agent itself, not of an IAM role. The value never changes, and it's a string of at most 512 characters.

A null value has a defined meaning: that agent was created without an ARN. Your code should therefore treat the field as nullable. If you need an identifier for every agent in the list, including those with a null `resource_arn`, use the `id` field, which is the agent's unique identifier.